**Briefing: the computer use tool reaches general availability**

Anthropic announced in its claude.com changelog that the computer use tool is generally available. The tool, whose actions include clicking, typing and taking screenshots, left beta together with a new toolset version, `computer_toolset_20260801`. That identifier names the generally available release, and the changelog entry is listed for API accounts.

Anthropic described three properties of `computer_toolset_20260801` in the announcement:

- **Batch actions.** A click, a type and a screenshot can come back as one turn. Anthropic's stated result is that "your agent makes fewer round trips for the same work." The amount of work stays the same, and what falls is the number of back-and-forth exchanges needed to finish it.
- **Zoom on by default.** In this toolset version, zoom is enabled from the start, so a developer who adopts the version begins with it switched on.
- **Configuration per member.** The toolset is made up of members, and each one can be configured through `configs`.

A developer reading about computer use can therefore tie these features to one name. Batch actions, default zoom and member configuration through `configs` were all presented as features of `computer_toolset_20260801`, the version under which the computer use tool came out of beta.